**Q: Just starting with self-hosted Claude Managed Agents. What are my options for where the polling and the tool calls actually happen?**

There are two layouts. The simpler one is `EnvironmentWorker.run()`, an SDK loop that polls Anthropic's work queue and executes the tools in the same process.

The other layout gives every session its own container. You write a thin orchestrator around the SDK's mid-level poller (in Python, `client.beta.environments.work.poller()`), and for each `work` item it yields, the orchestrator starts a fresh container with the session's environment variables injected. That container's entrypoint runs either `ant beta:worker run` or `EnvironmentWorker(...).handle_item()`, which services one already-claimed item.

The entrypoint choice has one constraint: when the session attaches memory stores, `handle_item()` is required, because the `ant` CLI worker doesn't mount them.